Blast Radius is a Claude Code mod that normally shows its report on a risky command in a pane, but a pane needs room. When the terminal is narrow, Claude Code doesn't place it. The mod checks `isPlaced` and, if the pane was not placed, draws the report in the `AbovePrompt` band, the area above the prompt. Its requirements call for a terminal about 144 columns wide or more to get the side pane.